# Code Review: A Test Command for a Python MCP Server

A developer submitted this command for testing the `find_available_rooms` tool of a room booking MCP server with the MCP Inspector, the testing tool for MCP servers. The server will later be connected to a recent release of Claude Code.

```bash
npx @modelcontextprotocol/inspector --cli python path/to/server.py \
  --method tools/call --tool-name find_available_rooms \
  --tool-arg day=2027-03-02 --tool-arg hour=10 --tool-arg people=6
```

**What is right.** The Inspector is given the server's start command, `python path/to/server.py`. It launches the local server itself and speaks MCP to it as Claude Code does. The call is also formed correctly, with `--method tools/call`, a `--tool-name`, and one `--tool-arg` for each of the three inputs. Those inputs reflect a real staff request (six people at 10 a.m.) and are the values Claude would choose for it.

**Change 1: add a run with the newer protocol version.** Recent Claude Code releases request MCP version 2026-07-28, which the Inspector calls "modern" and doesn't use by default. On the command line the flag goes after `--cli`:

```bash
npx @modelcontextprotocol/inspector --cli --protocol-era modern python path/to/server.py \
  --method tools/call --tool-name find_available_rooms \
  --tool-arg day=2027-03-02 --tool-arg hour=10 --tool-arg people=6
```

**Change 2: say where to run it.** Add a note that the command belongs in the virtual environment where the MCP Python SDK is installed.

**Change 3: judge the result, too.** After the call, check that what comes back gives Claude enough to answer the staff member.

**Before extending this to `book_room`.** That tool changes data, so point the server at test data before calling it.